**I'm new to the Claude API. If I never choose how much of Claude's reasoning to show, is there a default? Anything else that could trip me up once reasoning is on?**

Yes to both. Thinking, Claude's reasoning before an answer, has display defaults, and certain limits apply to requests that use it. Both are listed in the Thinking configuration reference at https://platform.claude.com/docs/en/build-with-claude/thinking/reference/configuration, alongside the `thinking` field. Display doesn't affect cost: the bill is the same for every `display` value, so hiding the thinking text saves nothing. One limit to plan for is `max_tokens`, a hard cap on thinking and text together. Setting it too low cuts off the answer.